**Presentation tools**

A presentation tool is a UI component exposed to the model as a tool, such as `present_products`, `present_itinerary` or `present_plan_comparison`. The model calls it with typed arguments, the server validates and enriches the call and emits an event, and the client renders it. Anthropic's commerce agents guide (Ali Shazal and Matthew Koen, September 2, 2026) calls this the pattern that has held up. Since the components are tool calls, they already sit in the messages array in native format, so reloading an old conversation requires no re-parsing.